Every time one of the IAM roles from your Amazon S3 storage setup is assumed, the caller should be the Anthropic AWS account written in your setup file. You can confirm this for Enterprise Frontier Safeguards, in beta on Claude Platform, by reviewing the `AssumeRole` calls into those roles. Do the review in `us-east-2` no matter which region holds the bucket, using the **Event history** view of AWS CloudTrail. Tell your Anthropic account team if a different caller appears there.